**I'm only a developer in our Claude Console organization, though I'm Workspace Admin of my team's workspace. Do I have to ask an org admin to get our spans sent to the company's OpenTelemetry destination?**

Possibly not. The organization developer role combined with Workspace Admin in a workspace lets you add that workspace to a destination, or remove it, when the destination's coverage is **Selected** (only chosen workspaces). On the OpenTelemetry settings page, point the **Workspace** filter at your workspace and open **More actions** in the destination's row.

Claude Platform on AWS works differently. Its Console doesn't have a Workspace Admin role, so the IAM policy decides who can add a workspace to a destination or take it out.